**Where review decisions are made in a critique playground**

To rule on a proposed document change, a reviewer uses a card that gives a line reference ("Line 3", or a range like "Lines 17-24") and the suggestion text. The card offers Approve, Reject and Comment buttons, shows Reset once a decision exists, and can include a textarea for a comment. Four tabs (All, Pending, Approved, Rejected) narrow the list, while header stats count each status. Together these form the right-hand suggestions panel of the document-critique template in Anthropic's playground plugin.